A sprint ticket at a veterinary-scheduling company reads: "Build a connector so our coding assistant can reach our agents, sessions and files." The estimate is several days of wrapper code.

The ticket can be closed without writing it. Claude Code works with Claude API resources through the `ant` CLI and needs no custom integration code. It runs `ant` commands, parses their structured output and uses the results to complete the request. The CLI has to be installed and authenticated beforehand.

The chores that the team had in mind become sentences typed into Claude Code:

* "Pull the events for session `session_01...` and tell me where the agent got stuck."
* "Upload every PDF in `./reports` to the Files API and print the resulting IDs."
* "List my recent agent sessions and summarize which ones errored."